Rosa is putting together a slideshow for her grandparents' anniversary party. The picture she most wants to open with, a decades-old snapshot of the couple outside their first house, is soft and speckled, and the faces are hard to make out. She keeps it in her MegaScenes library and would like a cleaner copy.

Image Enhancer, a plugin listed in the Claude marketplace, is built for this kind of photo. It sharpens and restores a blurry, noisy or old photo from the user's MegaScenes library. According to its listing, the result has cleaner detail, less grain and restored faces, and it comes at a higher resolution. Those improvements line up with Rosa's complaints about softness, speckle and indistinct faces. She can get the plugin through the "Add to Claude" link on its marketplace page.